**Glossary for new Claude Enterprise plugin administrators**

These terms recur throughout the Plugins API, which serves Claude Enterprise organizations only. Claude Platform (Claude Console) organizations and organizations with HIPAA readiness enabled cannot use it.

**Plugin.** A package that extends Claude for an organization's members. It may hold any mix of six component types: skill, command, agent, hook, MCP server and CLI.

**Skill.** Instructions and files. Claude itself loads them when the task at hand calls for them.

**Command.** A saved prompt. Nothing happens until a member types `/` followed by the command's name.

**Hook.** An action tied to a session event, for example the moment before Claude uses a tool. It runs automatically when that event occurs.

**Marketplace.** A container of plugins, owned either by the organization or by one member as a personal marketplace. A plugin's name has to be unique only inside its own marketplace.

**`owner.type`.** The plugin field that tells whose marketplace holds the plugin: `organization` or `user`.

**`manual` marketplace.** A marketplace filled by uploads. The Plugins API can upload only into an organization-owned one. A member's personal `manual` marketplace takes its uploads in claude.ai.

**Library marketplace.** The organization-owned `manual` marketplace that receives an upload when no marketplace is named. It does not exist until the first upload to it creates it.

**Version.** The immutable result of one upload. An upload through the API, an upload in claude.ai and a Git synchronization each produce a new version, and none of them alters an existing one.